# Outbound channels in Claude Code's HIPAA settings example

The anthropics/claude-code repository includes `settings-hipaa.json`, a sample `managed-settings.json` for an organization that has the HIPAA configuration applied and wants to limit how session content can leave a developer's computer. Its README recommends it as a starting point only. Several groups of keys each close a different route.

The first route is Claude's tools. The `permissions` block blocks five tools that send content off the computer: WebFetch, Projects (file uploads to a claude.ai project), SendUserFile, ShareOnboardingGuide and Artifact. The same block keeps Claude's own file reads and edits out of credential files and folders, and it removes bypass permissions mode.

Product features form the second route. Six keys, `disableRemoteControl`, `enableArtifact`, `syncClaudeAiSkills`, `syncClaudeAiPlugins`, `crossSessionInbound` and `skillOverrides`, together turn off Remote Control, artifact publishing, claude.ai skill and plugin sync, inbound messages from other sessions, and `/auto-mode-setup`. A separate `autoMode` key keeps the built-in auto mode rules in force. Auto mode is the mode in which a classifier reviews each action in place of a person.

Telemetry and reporting make up the third. The `env` block sends OpenTelemetry metrics and events to the organization's own collector, with prompt text, response text, tool details, tool content and raw API bodies turned off. It routes traffic through the organization's proxy, and it switches off error reports, `/feedback`, the feedback survey and `/install-github-app`. Managed `env` values overwrite the shell in a terminal. When Claude Desktop or a runner starts the session, however, its launch environment takes precedence.

One variable is left out. The file doesn't set `CLAUDE_CODE_DISABLE_NONESSENTIAL_TRAFFIC`, because that variable turns off the auto-updater and leaves WebFetch on.